**Too many helpers at once**

Rafael, an analyst at a publishing house, built an agent with the Claude Agent SDK to summarize a backlist of several hundred manuscripts. To finish quickly, his main agent hands out every manuscript to its own helper agent simultaneously, and the run starts failing because requests are being throttled.

Those helpers are subagents, and launching many in parallel is a fanout. Large parallel-subagent fanouts can hit rate limits, a known limitation of the Agent SDK that a deployment design should account for. The recommended approach is to break the work into smaller batches rather than issuing one wide dispatch.

Rafael restructures the job so that a modest group of manuscripts goes out to subagents, those results come back, and the next group follows until the backlist is done.